**Prompt cache hits on our message history vanished after a deploy. The only diff touches the `thinking` object. Related?**

Check whether the `type` value now differs from one request to the next. On the Claude API, changing the thinking type between requests makes cached messages miss the prompt cache. An example is sending `thinking: {"type": "adaptive"}` on one request and `thinking: {"type": "disabled"}` on the next, on a model that accepts `"disabled"`.

To avoid this cause of misses, keep the same thinking type across the requests that share cached messages. If the goal was more or less reasoning on a single turn, you can steer thinking from the prompt for that turn.